**The Zoom plugin's advice on choosing a Meeting SDK or RTMS bot**

The Meeting SDK Bot (Linux) guide in the Zoom plugin recommends a Meeting SDK bot when you need to interact with the meeting through chat or reactions, need local recording control, want to be visible in the participant list, or are processing your own meetings. It recommends an RTMS bot, the invisible read-only alternative, when you only need to observe or transcribe, want minimal resource usage, prefer invisible operation, or are processing external meetings.